**Q: I want to see the system prompt of the bot in the Slack × Claude Managed Agents quickstart. Where is it defined, and where are the agent's settings?**

Both are in one file, `agents/slack-assistant.md`, inside `managed-agents/slack` of the anthropics/claude-quickstarts repository. The file's frontmatter, the block of settings at the top of the Markdown, is the agent's configuration. The prose below it is the system prompt. The agent's environment is defined separately in `environments/slack-assistant.yaml`. The `ant` CLI's `ant apply` command reads the agent from the Markdown file and the environment from the YAML file. It shows you a plan and creates both resources once you approve.